Steps two and three of the replay protocol in Anthropic's On-Call Kit (`eval/replay.md`) are "Blind the input" and "Run live." For each holdout, a resolved incident used as a test case, the input is cut down to what was knowable at detection time: the triggering alert or first message, with no thread and no resolution. The `triage` skill, a markdown instruction file for triaging an alert, is then invoked read-only against real connections, and it produces the diagnosis exactly as it would have been posted.